More than 60 languages, adjustable tone and detail level, and export to two file formats, PDF and PPTX, are what one Claude marketplace plugin offers, by its own listing's account. The listing says users can do these things while staying in their workflow in Claude. The plugin making these claims is Gamma, which builds presentations, documents, social media posts and websites with AI.